The night before handing his finance plugin to the accounting team, Raj realizes that nothing tells them what it contains or how to start it. The create-cowork-plugin skill in Anthropic's knowledge-work-plugins repository says every plugin should include a `README.md` with five parts.

Overview states what the plugin does. Components lists its skills, agents, hooks and MCP servers. Setup covers any required environment variables or configuration. Usage explains how to trigger each skill. Customization mentions `CONNECTORS.md` if that file exists; it is the file a Cowork plugin has when it references external tools by category rather than by specific product.

Raj's plugin needs one token from each user's environment, so he names that variable under Setup. His plugin also has a `CONNECTORS.md`, which he points to under Customization.